**From one complaint to a principle, counted once**

Feedback on a Claude-powered app often names a single instance, such as a complaint about Wikipedia citations. A grading rule that bans only that domain captures the example but not the concern, which is source quality, so "cites credible sources" is the better wording. A second hazard is overlap, where a pair of differently worded rules measure one quality and count it double. Eval rubric authors handle these by generalizing each criterion to its principle and checking the set for duplicates.